**`converted=false` for Zoho CRM lead lists**

`converted=false` is the setting that skills in Anthropic's Small Business plugin are told to pass when they pull a working lead list from Zoho CRM. It is also the default value.

```
converted=false
```

The plugin's shared CRM-of-record reference gives the reason: without it, a closed-won customer reappears as someone to call. A converted lead is one that Zoho has already turned into a Contact, an Account and a Deal, so it no longer belongs in the open pool of leads.